Page size, position and sort direction are the three things a request can control when paging through most Claude Managed Agents (beta) lists. Size goes in the `limit` query parameter, position in `page`, and direction in `order`, which exists only on endpoints that support sorting. In return, the response says where to go next. Moving ahead uses the cursor in `next_page`. Moving back needs an endpoint with backward pagination, currently `GET /v1/sessions` and nothing else, and the cursor for it is in the field `prev_page`.